**Migration memo: moving a Go assistant on AWS to Managed Agents**

Our Go assistant calls Claude through the Messages API on Amazon Bedrock and uses the Go SDK's tool runner, a beta helper that runs our tools whenever Claude calls them. The setup has this shape, with `calculateSum` as a tool defined through the SDK helpers and client configuration simplified:

```go
client := anthropic.NewClient()
runner := client.Beta.Messages.NewToolRunnerStreaming(
	[]anthropic.BetaTool{calculateSum},
	anthropic.BetaToolRunnerParams{
		BetaMessageNewParams: anthropic.BetaMessageNewParams{
			Model:     anthropic.ModelClaudeOpus5_6,
			MaxTokens: 1024,
			Messages: []anthropic.BetaMessageParam{
				anthropic.NewBetaUserMessage(anthropic.NewBetaTextBlock("What is 15 + 27?")),
			},
		},
	},
)
```

**What changes in responsibility.** Today this runner drives the agentic loop, the repeated cycle of sending a request, running the tools Claude asked for and returning their results. Under Managed Agents that loop belongs to the session. Our process keeps a narrower job: a session tool runner executes our tools when the session makes custom tool calls.

**What stays the same.** We can remain in Go. The session tool runner ships in three SDKs, Python, TypeScript and Go.

**What changes in hosting.** Amazon Bedrock lists tool runner support for the Messages API only, and so does Amazon Bedrock (bedrock-runtime). The AWS offering that has a Managed Agents entry is Claude Platform on AWS. It is one of two platforms that list the tool runner for both APIs, the other being the Claude API. On each of those two, both the Messages API and Managed Agents entries are beta and cover all models.

**Proposal.** Target Claude Platform on AWS for the Managed Agents version, with the Claude API as the alternative, and record in the plan that the tool runner remains a beta dependency on either one.